A junior developer at a cosmetics brand has inherited a Celigo import from a colleague who left. It appears to run, but he is unsure whether it was set up well and has nobody nearby to give a second opinion.

The Celigo plugin, available in the Claude marketplace, includes a command for this check:

```
/celigo-review-config
```

It reviews a Celigo resource config and flags issues against best practices. The config can belong to a flow, an export, an import, a connection, or a mapping. The input is whatever the user pastes in, so he copies the import's config and pastes it with the command. He can repeat the step for the connection or mapping that goes with the import and get issues flagged for each.